Say one install of your Claude Enterprise MCP tunnel stack shows a server certificate ending in 70 days, and another shows 12 days. Both use a setup token or your own CA. The second has a problem to troubleshoot, since functioning renewal leaves roughly 30 days or more. The first is unproven: come back when those 70 days have dropped below 30. Reading the expiry date this way, install by install, is how you check the daily renewal.